**"Retrying a refused request on another model": the pattern in three steps**

"Retrying a refused request on another model" is the title of a Claude Platform example for handling refusals in the developer's own code. A refusal is a request that the model declines. The pattern has three parts. First, the application's code detects the refusal. Next, it sends the request to a second model. Finally, it keeps the conversation on that second model. Because both the detection and the retry are written in the application, this is a client-side approach, and it is one of several ways to handle refusals on Claude Platform.